A science writer at a cancer research institute keeps a note titled "things to test AI on." Its entries read like "edit an abstract" and "spot a weak argument." When he sits down to run a test, he has nothing concrete to give Claude and no way to decide whether the reply was good.

His note needs the structure of a personal benchmark, as taught in Claude Academy's beta course "AI Fluency for Scientists." Every item in such a benchmark has two parts. The first is the input, the actual material that Claude works on, such as a paragraph from a draft, written out in full. The second is what good looks like, the criteria that a passing answer meets. "Edit an abstract" thus becomes the complete text of one abstract plus a statement of what a passing edit looks like.